Noor supports a product team that uses Claude Tag daily. The company now runs Claude's coding work on its own hosts, and in the Claude Tag sessions running there, Claude can't use the bundles the team depends on.

The missing piece is a proxy. Claude Tag sessions can run in Claude Code self-hosted environments, which execute cloud sessions on infrastructure the organization operates. In those sessions, though, Claude can use Claude Tag bundles only through a self-hosted Agent Proxy, a proxy the organization runs in its network that adds saved credentials to sessions' requests.

Noor's fix is to have the platform team run that proxy. They should know that it is in public beta, needs Claude Tag, and sends request details to Anthropic. Self-hosted environments are also in public beta, on Team and Enterprise plans, and are off by default.